A technical writer named Owen has gathered two skills and a custom agent into a folder to share with teammates. He has stalled because he believes he must first write a JSON file describing everything inside.

For a Claude Code plugin, that file is the manifest, located at `.claude-plugin/plugin.json`. Plugin directories typically contain one, but it is optional. When it is omitted, Claude Code auto-discovers the plugin's components from the directory layout, so a folder arranged like this can be loaded through the Claude Agent SDK as it is:

```text
my-plugin/
├── skills/
│   └── my-skill/
│       └── SKILL.md
└── agents/
    └── specialist.md
```

Owen points the SDK's `plugins` option at `my-plugin/`, the root directory. If he adds a manifest later, it has to be valid JSON, which is one of the things to check when a plugin fails to load.